At a digital agency, one developer submits an overnight job in which Claude writes alt text for a client's site. A colleague's reporting script looks for that job the next morning and cannot find it, though it lists plenty of other jobs.

Batches in Claude's Message Batches API are scoped to a Workspace in the Claude Console. A request can view all batches created within the Workspace it runs in, together with their results. The first thing to check is whether the reporting script's requests run in a different Workspace from the one where the alt-text batch was created.

Running the script in the same Workspace makes that batch visible. The scope is broad inside a Workspace: the script sees every batch created there, including those submitted by teammates, and their results remain downloadable for 29 days after creation.